**What happens when `auto` can't decide about a call?**

In Claude Managed Agents, `auto` is the permission policy that lets the server evaluate each tool call, and one of its three outcomes is a pause. That outcome occurs when the server reached no determination. The session then pauses exactly as it would under `always_ask`, the policy that always waits for your approval, and your client responds with a `user.tool_confirmation` event:

```json
{ "type": "user.tool_confirmation", "tool_use_id": "sevt_abc123", "result": "allow" }
```

Use the ID of the triggering tool-use event as `tool_use_id`, and send `"result": "deny"` to reject the call. An application that uses `auto` still needs code to handle these confirmations.